A marketing coordinator copies picture links from Notion pages into a newsletter draft each morning, and by lunch many of them no longer load.

The notion-api skill in Anthropic's claude-tag-plugins repository explains the cause. Notion's `image`, `video`, `audio`, `file` and `pdf` blocks come in two forms: `{type:"external", external:{url}, caption}` and `{type:"file", file:{url, expiry_time}}`. The `file` form is hosted by Notion, and its URL expires after about 1 hour. The remedy is to re-fetch the block, for example with `GET /blocks/{id}`, rather than reuse the old link.

Creating media has its own restriction: only `external` is accepted. A picture added through the API is given like this:

```json
{"type": "image", "image": {"type": "external", "external": {"url": "https://example.com"}}}
```